Retrying immediately at full volume is the wrong response when the Claude API rejects a sudden jump in traffic with a 429. The pause should last no less than the seconds in `retry-after`. After that, traffic should stay at a rate that succeeds and then grow by one step per minute at most. A step is the amount by which usage may exceed its recent per-minute peak. This procedure applies to ramp limit errors, which the Messages API marks with `ramp_limit_exceeded` in `error.details.error_code`.